**Worked example: from anonymous conversations to a product decision**

This example follows how the Epilepsy Foundation learned what users wanted from Sage, its Claude-powered AI epilepsy assistant. The account comes from David-Alexandre Jost, the Foundation's Chief Technology and Innovations Officer, in an interview with Anthropic.

**The constraint.** Sage sessions are anonymous, and the Foundation does not follow people from one visit to the next. A lot of the usual analytics are therefore unavailable.

**The method.** Jost used Claude Opus to write a weekly report on the behaviors seen inside Sage, which let the Foundation analyze conversations at scale.

**The refinement.** He had been running the report for about six weeks when he was interviewed, and he said it got better each time. Part of the reason was his own weekly feedback on which conversations to focus on. The report picked out conversations worth sharing with the team as great stories, and others that pointed to a problem on the prompt side where a guardrail needed tightening.

**The finding.** What stood out to Jost was how many power users treat Sage as a diary and want it to remember. Many people in the community live with cognitive challenges, he said, so a conversation from a few days ago can be hard to recall. Sage could not hold onto such details at that point, because every session started fresh.

**The decision.** That single insight was driving the next iteration, called Sage Next. Jost said it adds authentication and long-term memory, so it can carry something a person shared weeks ago into a later conversation. It can even flag a medication risk that the person might have forgotten to raise with their neurologist.